A medical monitor covering an immunotherapy study and an implant study needs to decide which problems deserve closer watch than the rest. Anthropic's clinical trial protocol skill calls these events of special interest and lists them by intervention type. For drugs and biologics it names infusion reactions (hypersensitivity, cytokine release syndrome); immune-related adverse events for immunotherapy (pneumonitis, colitis, hepatitis, endocrinopathies, dermatitis, neuropathies); organ-specific toxicities (cardiotoxicity, nephrotoxicity, hepatotoxicity, neurotoxicity); hypersensitivity reactions such as anaphylaxis and severe allergic reactions; and tumor lysis syndrome for oncology interventions. For devices it names malfunctions, meaning any failure to operate as intended; migration or displacement; fracture or breakage; infections related to the device, including surgical site infections; need for removal or revision; and device-related thrombosis or embolism.